**What the openshell-policy run on OpenShell 0.1.2 settled**

The openshell-policy reference in anthropics/claude-quickstarts was run end to end on NVIDIA OpenShell 0.1.2, which settled several earlier open points. Policy denials fail fast, showing as `curl: (7)`, not as a 403 and not as a hang. The gateway's ports are unreachable from inside a sandbox. The six worker routes in `base.yaml` serve a Claude Managed Agents session that has no skills or memory store.